# `API returned an empty or malformed response` during compaction

`API returned an empty or malformed response` concerns a retried summary request during compaction, the step that shortens a conversation by summarizing it, in Claude Desktop on third-party (3P) with an LLM gateway. After certain streaming failures, such as a stream that stops partway, Claude Code sends the request again with `stream` set to `false`. The message means this non-streaming request received a success status, but its body wasn't a Messages API response: for example an empty body, an HTML page, a stream of server-sent events, or JSON in another format.